Duplicate bug reports at a software company are spotted by a Claude API tool, and two faster setups for it finish within a whisker of each other. The developer leans toward the one with the smaller raw number of seconds.

In a measured latency search, where many latency changes are weighed on an eval, the test for what counts as a difference in seconds is chosen before comparing. If that test can't separate two configurations (combinations of model, effort and thinking), they are tied, and the tie is settled in a fixed order. Higher quality wins first. If quality doesn't settle it, lower cost wins. After that, the pick is the configuration with fewer changes from the baseline, which is the current setup. A slightly lower time that fails the test carries no weight in this order.